**Between "always ask" and "never ask" for a ski resort's site agent**

A ski resort's agent updates trail-status pages. The developer built a queue that pauses every action for a staff member's click, and mornings now start with dozens of approvals for simple file reads. He wants reads to flow, page edits to wait for a person, and shell commands to be judged one by one.

Claude Managed Agents (beta, header `managed-agents-2026-04-01`) handles this per tool. Each entry in the `configs` array of `agent_toolset_20260401` can set a `permission_policy`, which decides among three behaviors: the tool's calls run without confirmation, they require confirmation, or they go to the server, which evaluates each call. He can give the `read` entry the first, the `edit` entry the second and the `bash` entry the third, with each entry identified by its `name`.